**I'm writing my own function to hand AWS credentials to the `AnthropicBedrock` client. What shape should it have, and is a session token required?**

For the Anthropic SDK for AWS Bedrock (`@anthropic-ai/bedrock-sdk`, for TypeScript and JavaScript), a custom credential provider follows the `AwsCredentialIdentityProvider` interface. Write it as an async function that returns an object with `accessKeyId`, `secretAccessKey` and `sessionToken`:

```js
const customCredentialProvider = async () => {
  return {
    accessKeyId: 'your-aws-access-key-id',
    secretAccessKey: 'your-aws-secret-access-key',
    sessionToken: 'your-aws-session-token',
  };
};
```

The session token is not required. `sessionToken` is optional and is used with temporary credentials. To connect the provider, return it from the async `providerChainResolver` option of `new AnthropicBedrock(...)`. This approach suits non-Node environments such as Vercel Edge Runtime, which lack the default AWS credential provider chain.